**How do I work out which Purview label, and from which Microsoft tenant, a blocked-label event refers to?**

Use two required string fields on the activity. When a Microsoft Purview sensitivity label is added to or removed from your organization's blocked labels, the Claude Compliance API (`GET /v1/compliance/activities`) records `org_purview_sensitivity_label_updated`. Its `label_id` is the sensitivity label's ID in Microsoft Purview. Its `entra_tenant_id` is the directory (tenant) ID of the Microsoft Entra tenant that the label belongs to. Since both are required, you can expect them on every activity of this type. The label is identified by that ID only; the activity has no field for the label's name.